**Q: Walk me through the mechanics. What happens between mounting a repo and the agent following one of its skills?**

In Claude Managed Agents (beta), it goes in two stages. First, the session-start scan of the root `.claude/skills` directory gives the agent three details per skill: its name, its description, and its path in the sandbox. Second, when a task matches a skill, the agent reads that skill's `SKILL.md`, along with any scripts and resources shipped with it.

Discovery relies on the `read` tool from the agent toolset. That tool is on by default, but an agent that has `read` disabled doesn't load repository skills at all.